The `budget_tokens` field of extended thinking, Claude Platform's deprecated `"enabled"` thinking type, has a floor and a ceiling. The floor is 1,024 tokens. Without interleaving (thinking between tool calls), the ceiling is anything below `max_tokens`. The Claude API answers with a 400 error when the value is under 1,024, and also when it matches or exceeds `max_tokens`. For example, with `max_tokens` at 4,000, a budget of 2,000 is valid, while budgets of 1,000 and 4,000 are rejected.